Pre-upload checks run only on brand-new plugins in a mapping startup's pipeline, on the assumption that updates are treated more leniently. Then an update to the survey-review plugin, swollen with sample terrain files, comes back with `413`.

The Plugins API for Claude Enterprise organizations holds a new version to the same upload requirements as a plugin being created. A request to `POST /v1/organizations/plugins/{plugin_id}/versions` is answered with `400` when the upload breaks those requirements, and with `413` when the request body is over 200 MB.

The pipeline should therefore run its checks on every upload, first or fiftieth. A `413` calls for trimming the request body to fit the 200 MB limit, for example by removing the sample files. A `400` from the upload requirements calls for correcting the plugin's files before sending them again.